A law firm's IT administrator hears that attorneys paste text from an adversary's documents into spreadsheets. She assumes that wrapping each field in quotation marks makes the files harmless.

The `/claim-chart` skill in Anthropic's claude-for-legal repository (Litigation Counsel plugin) warns that it does not. Verbatim evidence from adversarial material, such as opposing counsel's contentions, competitor product manuals, third-party prior art, scraped web pages, deposition transcripts and discovery productions, can contain strings like `=HYPERLINK(...)`, `=cmd|...!A1` or `+WEBSERVICE(...)`. A spreadsheet executes these as formulas, turning the chart into a data-exfiltration or remote code execution (RCE) vector when an attorney opens it. RFC 4180 quoting alone does not defeat this, because the leading `=` is still interpreted. The skill's remedy is to prepend an apostrophe (`'`) to such cells in CSV, XLSX and Sheets outputs.